When a Claude Tag request to AWS fails because its hostname has no usable region, switch to the regional endpoint, `service.region.amazonaws.com`, or for S3 also `bucket.s3.region.amazonaws.com`, and confirm that the federated connection's **Allowed hosts** include it. In valid hosts such as `api.ecr.us-east-1.amazonaws.com` and `my-bucket.s3.us-east-1.amazonaws.com`, the region sits directly before `amazonaws.com`. Certain services are signed with no region, but for the rest this position matters because the hostname is where Agent Proxy gets the service and signing region.